**Q: I assume Zoom actually tests my Team Chat bot's endpoint when I hit Save in Marketplace. Is that right?**

Yes. According to the chatbot setup example in the Zoom plugin (partner-built, in Anthropic's knowledge-work-plugins repository), saving the Team Chat Subscription settings in Zoom Marketplace makes Zoom send an `endpoint.url_validation` request. It goes to the Bot Endpoint URL, the address where your bot receives webhook events. If validation succeeds, you see a green checkmark.

The sample bot is ready for this request because its webhook handler switches on the `event` field of the request body and has a case for it:

```javascript
case 'endpoint.url_validation':
  return handleUrlValidation(req, res);
```

In the example's order of steps, the server and ngrok are already started before the Marketplace settings are saved.